Glossaries for three languages live inside one instruction file at a translation agency, and it has reached 720 lines. A German job makes Claude load the Japanese and Portuguese terms too.

The file is the `SKILL.md` of an Agent Skill, and the guideline is to keep its body under 500 lines for optimal performance. Once loaded, every token in it competes with conversation history and other context. Longer content should be split out using progressive disclosure, meaning Claude reads additional files only when a task needs them.

The agency keeps an overview in `SKILL.md` and points to each glossary:

```markdown
German terms: see reference/german.md
Japanese terms: see reference/japanese.md
Portuguese terms: see reference/portuguese.md
```

File references should stay one level deep, so `SKILL.md` points straight at each glossary with no chain of files in between. Unread glossaries stay on the filesystem and consume no context tokens.